A Python developer at a recipe app wants a startup log showing every cap that applies to the app's Claude workspace and where each one comes from. Today she copies the numbers from the Claude Console into a config file.

The Rate Limits API, part of the Admin API, exposes this in the Python SDK. Pass the workspace ID and `include_inherited=True`, which adds inherited organization values to the workspace's own overrides:

```python
client = anthropic.Anthropic()

rate_limits = client.organization.workspaces.rate_limits.list(
    "wrkspc_01JwQvzr7rXLA5AGx3HKfFUJ",
    include_inherited=True,
)

for entry in rate_limits:
    print(entry.group.type, entry.models)
    for limit in entry.limits:
        print(f"  {limit.type}: {limit.value} ({limit.source.type})")
```

Iterating the result fetches more pages automatically. Each entry exposes `group.type`, `models` and `limits`, and every limit carries `type`, `value` and `source.type`. The default client reads the Admin API key from `ANTHROPIC_API_KEY`.